"Same number as before, rolling it back," writes a developer in the team chat. He had stopped a homebrewing advisor on Claude Fable 5.2 from stripping a per-turn reminder, then replayed the test conversations and saw just as much reasoning dropped.

The rollback is premature. With preserved thinking, the Claude API rejects `thinking` blocks that follow any edit to the system prompt, tools or earlier messages. His first-break pair, the two requests where a conversation first broke, held three edits. The drop count can't move while any edit on that pair remains, so the replay probe shows identical breaks after a single correct fix.

The right evidence is the pair diff: run `prefix_diff.py` on the first-break pair and check that the reminder's line is gone. The probe is for the end-to-end re-measure, and it becomes meaningful only once every line on that pair has been cleared.